**Plugin or CLI: where each part of the SonarQube integration for Claude Code comes from**

SonarQube code quality and security analysis can be integrated into Claude Code through SonarQube Agent Plugins, a plugin listed in the Claude marketplace. The listing names five parts and divides them between two providers: the plugin and the SonarQube CLI (command-line interface).

| Part | Provider |
|---|---|
| Namespaced slash commands | The plugin |
| Guided skill for setting up the SonarQube CLI | The plugin |
| Startup check for CLI wiring | The plugin |
| MCP server registration | The SonarQube CLI, as part of setup |
| Secrets-scanning hooks | The SonarQube CLI, as part of setup |

On the plugin's side are the slash commands, which are commands typed with a leading slash and here kept under a namespace. The plugin also carries a skill that guides the user through getting the SonarQube CLI set up, along with a check that runs at startup and covers the wiring of that CLI.

The CLI's side has two items. One is the registration of the MCP (Model Context Protocol) server, and the other is the set of hooks for secrets scanning. The marketplace listing attributes the installation of both to the SonarQube CLI and places that installation within setup.

For a developer asking which component put a given part in place, the table gives the answer. A secrets-scanning hook or the MCP server registration traces back to the CLI's setup, while a slash command, the setup skill or the startup check traces back to SonarQube Agent Plugins itself.